A letterer spends her day copying translated lines out of one program and placing them onto comic pages in another. She wonders whether the two jobs could be joined.

Orange, a manga startup that uses Claude for translation, does join them. According to Anthropic's case study, Orange streamlines localization, the adapting of manga for readers of another language, by applying translations to images. This eliminates the need for multiple design or translation tools. The study explains why it helps: translation becomes part of the design process, so there are fewer intermediary steps and localization is more efficient. For the letterer's question, Orange's approach shows translation and page design handled in one simplified workflow rather than passed between separate tools.